**Recovering from a failed token refresh, a rejected login or a sign-out in Claude Code**

A missing or unrefreshable OAuth token in Claude Code calls for one command, `/login`. That covers messages starting `OAuth token refresh failed`, `JWT refresh failed: no OAuth token` and `OAuth token unavailable`, the last of which says logging in restores Remote Control. A rejected login or a sign-out, shown as `Claude.ai login was rejected` or `Signed out of Claude`, calls for two commands in this order:

```
/login
/remote-control
```